**Calling Claude repeatedly until the tool requests stop (Python)**

To let Claude on Google Cloud's Vertex AI use several tools for one question, a Python application repeats four steps: send the history to Claude, record the reply, run any requested tools, and record their results. A reply with no tool request ends the repetition, and the finished history is handed back. The application's helpers `chat`, `add_assistant_message`, `run_tools` and `add_user_message` cover those steps in that order. They are combined in a function named `run_conversation`, whose exit test appears here as pseudocode that needs a real check.

```python
def run_conversation(messages):
    while True:
        response = chat(messages)

        add_assistant_message(messages, response)

        # Pseudo code
        if response isn't asking for a tool:
            break

        tool_result_blocks = run_tools(response)
        add_user_message(messages, tool_result_blocks)

    return messages
```